**Getting patient, encounter and user identity into a token response**

An app may need to know which patient or encounter it is working with, and who the user is. In SMART on FHIR, requested scopes control which of these the token response carries. An `id_token` containing a `fhirUser` claim comes from `openid fhirUser`. Standalone selection of an encounter or a patient comes from `launch/encounter` (field `encounter`) or `launch/patient` (field `patient`). Both fields together, as EHR launch context, come from `launch`. Anthropic's Claude for Healthcare plugin lists these launch context scopes in `smart-auth.md`.